**Shared code that adds a second MCP header**

A helper function appends its own connector beta name to every call, while the calling code already supplies another. The Python SDK list below is the result, and the Claude API answers it with a 400 error:

```python
betas=["mcp-client-2025-11-20", "mcp-client-2026-11-21"]
```

The rejection comes from combining the November 2026 header with a second one from the same family. Every such name activates its own version of the MCP connector (beta), which calls tools on remote Model Context Protocol servers. Keep a single `mcp-client` header, and make it one that the platform accepts.